Wildcards and partial GUIDs in a federation rule's `subject_prefix` admit more Microsoft Entra identities than you intend, so they must never be used when Azure workloads reach the Claude API through Workload Identity Federation. Narrowing a rule to a single workload takes the managed identity's complete object ID. It can go in `subject_prefix` or, equivalently, in an exact claim match, and the Claude Console wizard fills in both. The exact claim match is `claims.oid`.